The Claude Gateway Terraform (Cloud Run) example in anthropics/claude-code deploys in two passes. Terraform creates the Artifact Registry repo but does not build or push the container image, so the image step falls between two applies:

```bash
terraform init

# 1. Create only the Artifact Registry repo
terraform apply -target=google_artifact_registry_repository.repo

# 2. Build and push the image

# 3. Full apply
terraform apply
```

The warning that Terraform prints about `-target` in the first pass is expected.